**Where do I report harassment in the claude-code-action community?**

Send the report to claude-code-action-coc@anthropic.com. That address reaches the community leaders responsible for enforcing the Code of Conduct of Anthropic's GitHub repository anthropics/claude-code-action, and it accepts reports of abusive, harassing or otherwise unacceptable behavior. The Code of Conduct states that "All complaints will be reviewed and investigated promptly and fairly." It also places an obligation on all community leaders to respect the privacy and security of the person who reports an incident.